**`validate_archive` and plugin sources outside the upload**

`validate_archive` in the Claude Enterprise Plugins API checks a zipped marketplace directory, yet plugins whose source lies elsewhere get only partial coverage. A source on GitHub but outside the repository is read anonymously, exactly as `validate_repository` reads it, so a private source shows up as not found. A source on any other host is not fetched by either endpoint. That plugin normally receives the warning `marketplace_validate_source_not_checked`, and its check happens when the marketplace really synchronizes.